Priya is building an internal support bot on her company's web server. She wants it to use tools that another program exposes, such as a set of GitHub operations, and she has started sketching a separate hand-written connector for each one. In the Model Context Protocol (MCP), that connecting role belongs to the MCP client. An MCP server is the program that provides tools, and the MCP client is the communication bridge between Priya's own server and such MCP servers. Her application reaches every tool that an MCP server provides through the client, which acts as its single access point. Instead of one connector per tool, she connects an MCP client to the GitHub MCP server and has her application ask that client for the available tools and for each tool run.